**I'm computing how long each workflow run spent paused by pairing idle events with the next running event. Any edge cases I should handle?**

Three of them apply to dynamic workflow runs in Claude Managed Agents (beta). First, a run can pause and resume more than once, with `status_running` and `workflow_run.status_idle` alternating, so add up every interval. Second, a model request already in flight during a budget pause can start a new run, and that run's first status event might be `workflow_run.status_idle`, with no `status_running` before it. Third, a run that ends while paused sends `status_ended` with no `status_running` ahead of it. An idle event may therefore never be followed by a running one, and `status_ended` should close the pause interval too.